**My tests mock a failing Claude API call, but the SDK hits my mock three times. Why, and how do I stop it?**

That is the default retry behavior. The Claude API SDKs retry a failed request up to two times, which makes three attempts in all. You change the count on the client, and a value of `0` turns retries off, so your mock sees a single call.

The setting's name depends on the language:

| SDK | Setting |
| --- | --- |
| Python | `max_retries` |
| TypeScript, PHP | `maxRetries` |
| Java | `.maxRetries()` |
| C# | `MaxRetries` |
| Go | `option.WithMaxRetries()` |
| Rust | `.max_retries()` |

The number counts retries after the first attempt, so the default of two yields three requests.